Remove RBAC Group Member is a beta organization endpoint of the Claude API that removes a User from an RBAC Group. It uses the `DELETE` method, and its path holds two IDs, `{rbac_group_id}` for the group and `{user_id}` for the User:

```
DELETE /v1/organizations/rbac_groups/{rbac_group_id}/members/{user_id}
```

The endpoint does not work on every group. Membership of groups provisioned by an identity provider (source type `"scim"`) cannot be modified via the API.